# How to get calendar events, alarms and timers working with Claude for Android

On all Claude plans, Claude for Android can create calendar events and set alarms and timers through the apps on your phone. Follow these steps when setting up, or when something isn't working.

1. **Prepare the calendar app.** Verify that one is installed, set your preferred app as the default for calendar events, and update it. These are the three checks to make whenever events aren't opening correctly.

2. **Prepare the Clock app.** It has to be enabled and up to date. If alarms or timers aren't being created, also check that "Do Not Disturb" settings aren't preventing alarms.

3. **Name the action in your request.** Say that you want to create an event, set a timer or send a message, and include details such as dates, times and durations. For an alarm, specify AM or PM and any recurring days: "Set an alarm for 6:30 AM every weekday." For a timer, say what it is for, which helps with labeling.

4. **Retry if Claude offers nothing.** When no card or prompt appears in the conversation, make sure you are on the latest version of Claude for Android, reword the request to be more specific about the action, and restart the app before trying again.

5. **Review the result in the destination app.** The app that receives the content, such as your calendar, may format it a little differently than Claude showed it. You can always make edits there before saving.